**Bar owners want a delivery day, the lookup only knows stock**

A brewery's wholesale chat uses `claude-opus-5-5` on the Claude API. Its `check_keg` function reports stock, but Claude calls it when bar owners ask about deliveries, because nothing says what the function leaves out.

The tool's `description` is the plain text field for this. It should state what the tool does, when to use it and when not to, and what each parameter means and how it alters the behavior. Important caveats belong there too, such as information the tool does not return when its name leaves that unclear.

```json
{
  "name": "check_keg",
  "description": "Returns how many kegs of one beer are in stock. Use it when a customer asks about availability. Do not use it for delivery questions. The beer parameter selects the product whose kegs are counted. It does not return prices or delivery dates.",
  "input_schema": {
    "type": "object",
    "properties": {
      "beer": {"type": "string", "description": "The product name, e.g. Harbor Pale Ale"}
    },
    "required": ["beer"]
  }
}
```